Years of open-source work have taught Dmitri that committees often fade away: meetings get skipped, and advice leaves no trace. He is weighing whether to invest time in Model Context Protocol (MCP) governance and wants signs that the group will stay active.

The MCP Governance Working Group's twelve-month success criteria, dated by 2027 Q4 on the assumption of charter approval in November 2026, test both worries. One requires that the group's advisory inputs to Core Maintainers are documented in at least 1 contested governance decision; those inputs are advisory and non-binding. Another requires that no session was cancelled for lack of an agenda in the preceding 6 months, with one alternative: a documented change of cadence also satisfies it. The group's monthly 60-minute working session is a standing slot, so Dmitri can attend it and see for himself.